**"Authentication failed" and nothing more**

A sports-statistics chatbot on EKS sends its pod token to `https://api.anthropic.com/v1/oauth/token` and is rejected. The response is a `401` `authentication_error` with the message `Authentication failed`. Adding more client-side logging has revealed nothing new to the developer.

That response from a Workload Identity Federation exchange is opaque: it doesn't say why the token was denied. The deny reason appears in the Claude Console instead, on the authentication history page at `https://platform.claude.com/keys/workload-identity?tab=history`.

She opens that page and reads the reason there. On EKS, the most common cause is a projected token whose `aud` claim differs from the federation rule, which is fixed by projecting a token with `audience: https://api.anthropic.com`. For workloads using AWS STS tokens, the most common AWS-side cause is an `iss` claim that doesn't exactly equal the registered `issuer_url`.